**`--append-subagent-system-prompt-file` in Claude Code**

`--append-subagent-system-prompt-file` is a Claude Code flag that reads the subagent system prompt from a file. It was added in version 2.1.261 on September 4, 2026, for prompts too large to pass on the command line.

```bash
claude --append-subagent-system-prompt-file ./subagent-prompt.txt
```

Here `./subagent-prompt.txt` is a placeholder for whichever file holds the prompt text.